**`Glob` tool input in a Claude Code PreToolUse hook**

`Glob` finds files whose paths match a glob pattern. In a Claude Code PreToolUse hook, a handler that runs before a tool call, its `tool_input` carries the string `pattern`, for example `"**/*.ts"`, and an optional string `path` naming the directory to search in. The default for `path` is the current working directory.

```json
{
  "hook_event_name": "PreToolUse",
  "tool_name": "Glob",
  "tool_input": {
    "pattern": "**/*.ts",
    "path": "/path/to/dir"
  },
  ...
}
```